**How specific is cache diagnostics on the Claude API? Will it point at the part of my prompt that changed?**

It identifies the area. Cache diagnostics is the opt-in feature, on platforms that have it, that compares each request with the previous one server-side. From the second turn onward, read `diagnostics.cache_miss_reason.type` in the response. It names where the two requests went separate ways: the model, the system prompt, the tools, or the message history. If it points at tools, for example, look at how your tool list gets built between calls. For this to work, every request needs a `diagnostics` object, with `previous_message_id: null` at first and the prior response's `id` afterwards. The values `previous_message_not_found` and `unavailable` name no location, because no comparison was made.